Amara, a research scientist, wants every code add-on she put into Claude Code to stay off from now on, without restarting with a special flag each morning.

Her add-ons are mods, plugins whose event handlers run inside Claude Code. One setting in `~/.claude/settings.json` turns off every mod she installed:

```json
{
  "disableAllHooks": true
}
```

The setting reaches further than mods. Her settings hooks (the shell commands, HTTP requests, or prompts configured in a settings file to run on events) stop too, and so does her custom status line. It also has two limits. Whatever her organization manages keeps running, and a settings file in a project can override her `true`. To bring the mods back, Amara undoes the same change in the file.